Halfway through a refactor, a frontend developer thinks of a quick question about another part of the codebase. She wants it answered without derailing the conversation she is in. Anthropic saw early users of Claude Code's agent view solve this by navigating between separate sessions, and it described the pattern on May 11, 2026. Agent view is the screen that lists all Claude Code sessions. From the middle of her session, she presses the left arrow to open it. There she starts a related task or a quick codebase question. The right arrow then takes her back into what she was doing. Peek, which shows the last turn of a selected session, displays the answer when it lands.